**How do I get a list of everyone in my Anthropic organization through the API?**

Call the List Users endpoint of the Claude API: `GET /v1/organizations/users`. It lists the members of the organization and is part of the beta organization endpoints in the API reference. The full URL is `https://api.anthropic.com/v1/organizations/users`.

Each member comes back as an object with an ID, name, email, role and the time the person joined. Results are paginated, with 20 members per page by default, so a larger organization needs either a higher `limit` or several requests to see everyone. The same endpoint can also narrow the list by email address or by role.